A recipe-planning startup has tightened the instructions for its meal-planning agent on Claude Managed Agents (beta). The developer is about to create a second agent with the new instructions and swap IDs throughout the app, worried that editing the original would disrupt customers who are halfway through planning a week of dinners.

A second agent isn't needed. Claude Managed Agents versions its agents: calling `agents.update()` (under `client.beta.agents` in the SDK) with a change creates a new version under the same agent ID. New sessions that don't pin a version pick up that new version. Sessions that were already created keep the version they started with, so a customer in the middle of a plan continues with the earlier instructions. The SDK sets the `managed-agents-2026-04-01` beta header on these calls automatically.